**Labeling one request `conv_42` while keeping content recording on**

An Anthropic Python SDK client records prompts and responses in its OpenTelemetry spans, and one request should also carry the conversation ID `conv_42`. Passing a dict with only the ID would replace the whole tracing option on the copy. Unpack the current settings first, then add the key:

```python
client = Anthropic(open_telemetry={"traces": {"content_mode": "content"}})

message = client.with_options(
    open_telemetry={**client.open_telemetry, "conversation_id": "conv_42"}
).messages.create(
    model="claude-opus-5-6",
    max_tokens=1024,
    messages=[{"role": "user", "content": "Hello, Claude"}],
)
```

The copying method here is `with_options()`. Avoid secrets or personal data in the ID, which is exported in either content mode.